**Diagnostics and code navigation from a Claude Code plugin**

To have Claude receive diagnostics and navigate code in a particular language, a Claude Code plugin includes an LSP server for that language. For Go, the plugin names the command to run, passes its arguments, and states which file extension belongs to the language:

```json
{
  "gopls": {
    "command": "gopls",
    "args": ["serve"],
    "extensionToLanguage": {
      ".go": "go"
    }
  }
}
```

With this declaration the Go language server is connected for `.go` files. The JSON belongs at the plugin root, in the file called `.lsp.json`.